**Q: I figured the HIPAA cleanup empties `local-agent-mode-sessions` completely. Why is there still stuff in it, and what's this `vm_bundles` folder?**

The cleanup targets task folders only. With the HIPAA configuration applied, Claude Desktop deletes Cowork (local mode) task folders after the inactivity period set by `cleanupPeriodDays`, except those for background sessions that Dispatch created. Everything else in `local-agent-mode-sessions` is data that Cowork keeps between tasks, such as memory and plugins, and Claude Desktop doesn't delete it automatically.

The `vm_bundles` folder is also in the Claude Desktop data folder. It holds the disk images of the virtual machine that runs Cowork's shell commands, and it isn't deleted automatically either. Securing and deleting the data in both places is your organization's responsibility.